**Q: Quick one: do I need to touch telemetry settings in the temporary profile when I disable bootstrap for an outage in Claude Desktop?**

Yes. Set both `disableEssentialTelemetry` and `disableNonessentialTelemetry` to `true` in the profile. Without a bootstrap server, both kinds of telemetry are on by default.

The temporary profile sets `bootstrapEnabled` to `false` so that users can start sessions while the server is unavailable. In that state, Claude Desktop uses the profile's settings, and your server's settings apply only if you copy them in. Include the two telemetry keys in the same deployment as the other profile changes.